Shortly after a push notification went out, a language-exam prep app saw a burst of Claude traffic. An hourly chart blurs it into one tall bar, and the engineer wants to know when it began and how quickly it faded.

Minute-level analysis is the purpose of `bucket_width=1m` on `/v1/organizations/usage_report/messages`, the usage endpoint of the legacy Usage and Cost API. Each bucket is a fixed one-minute interval. The default limit is 60 buckets, or one hour, and the maximum limit is 1,440 buckets, or one full day.

If the burst spans more buckets than a response holds, the engineer paginates: while `has_more` is `true`, the `next_page` value goes into the `page` parameter of the next request. The endpoint serves Claude Console organizations with Admin API credentials, and new integrations should use the Usage and Cost Analytics API (beta).